**What's the Ruby one-liner for writing Claude's generated output file to disk, and does the destination name come from the API?**

Download the file through the Files API, read it, and write it with `File.binwrite`:

```ruby
path = "results/summary.pdf"
File.binwrite(path, client.files.download(file_id).read)
```

In this code, `client` is your Anthropic Ruby SDK client and `file_id` is the ID of the file that Claude generated. As for the destination, it should come from you: choose `path` yourself instead of using the file's own name. The example hard-codes one, but any path your application decides on works. `client.files` is out of beta and needs no beta header, as long as you're on SDK version 1.64.0 or later.